**Which Claude models have a migration guide?**

Anthropic's Claude Platform documentation has four migration guides, meaning guides for upgrading from earlier Claude versions to the latest models:

1. Claude Fable 5.2 and Claude Mythos 5.2 migration guide
2. Claude Opus 5.6 migration guide
3. Claude Sonnet 5.6 migration guide
4. Claude Haiku 5.5 migration guide

Those four guides cover five models in total, because the first one handles both Claude Fable 5.2 and Claude Mythos 5.2. Each title names the new model, so choose by where you are going. A team upgrading an older Claude integration to Claude Haiku 5.5, for instance, would open the fourth guide.